**Verifying citations in a product-legal launch review**

Fabricated or misquoted citations in a launch review can steer a business wrong, so each one needs checking before a launch decision rests on it. The check covers accuracy, good law status and current enforcement posture, using Westlaw, CourtListener or the firm's research platform. Tags such as `[Westlaw]` and `[web search — verify]` show where a citation came from, and `verify` tags go first because their fabrication risk is higher. This warning, that referenced cases, statutes, regulations and enforcement actions are AI-generated and unverified against primary sources, is the "Citation check" in the default memo of the launch-review skill, product-legal plugin, Anthropic's claude-for-legal repository.